**Technical disagreement: MCP escalation path**

A technical disagreement in the Model Context Protocol (MCP) project has a first escalation that depends on where it arose. In a pull request, it goes to the Maintainer in scope. In a working group, it goes to the WG Lead (working group lead). In an interest group, it goes to the IG Facilitator (interest group facilitator). The second escalation is a Core Maintainer in all three cases, and the response time is 5 business days.